# Decision guide: one install command or two for Anthropic SDK tracing?

To trace the Anthropic SDK with OpenTelemetry, you always begin by getting the latest Anthropic SDK, through either a fresh install or an upgrade. Whether more packages follow depends on a single question: does the application already use the OpenTelemetry SDK?

- **Yes:** run only the Anthropic command.
- **No:** also install the OpenTelemetry SDK with a console exporter, the component that prints spans so that you can inspect them.

This guide covers C#, Go, PHP and Ruby.

**C#.** Always run the first line. The second is for projects new to OpenTelemetry.

```bash
dotnet add package Anthropic
dotnet add package OpenTelemetry.Exporter.Console
```

**Go.** The Anthropic module path ends in `/v2`. An application without the OpenTelemetry SDK fetches two more modules in one command.

```bash
go get github.com/anthropics/anthropic-sdk-go/v2@latest
go get go.opentelemetry.io/otel/sdk go.opentelemetry.io/otel/exporters/stdout/stdouttrace
```

**PHP.** The Anthropic command names Guzzle, constrained to `^7`, next to the SDK. The second line is the conditional one.

```bash
composer require "anthropic-ai/sdk" "guzzlehttp/guzzle:^7"
composer require open-telemetry/sdk
```

**Ruby.** There is an additional choice here, settled by looking at the `Gemfile`.

| Situation | Command |
|---|---|
| `anthropic` is absent from the `Gemfile` | `bundle add anthropic` |
| `anthropic` is already in the `Gemfile` | `bundle update anthropic` |
| The OpenTelemetry SDK is not in use yet | `bundle add opentelemetry-sdk` as well |

A Ruby application that already has both gems therefore needs only `bundle update anthropic`.